**The `anthropic` provider: two exclusive features**

`anthropic` is the `inference.provider` value that sends a self-hosted Claude Managed Agents server's model calls to the Claude API. It alone supports two features. The first is region pinning, where an agent sets `inference_geo` to fix where inference runs. The second is server-side model fallback, where another Claude model can answer a request that a safety classifier declines. With `bedrock`, `vertex`, `foundry`, or `gateway`, the server refuses requests that set `inference_geo`, and a declined request ends the turn with a refusal.